# Note to the AWS team: please deploy this CloudFormation file

Hi Tomasz,

The setup file and deploy command for our Enterprise Frontier Safeguards (EFS) bucket are attached. EFS is in beta on Claude Platform. Its customer-owned storage option keeps a workspace's Sealed Safety Data in an Amazon S3 bucket in our own AWS account.

I got both attachments from the **Create in AWS** step of the **Connect storage** dialog in the Claude Console, after entering the bucket's details. I've filed copies in our repository, because the Console stops showing the file and commands once **Test setup**, its check of the finished setup, passes. You don't need to click anything in the Console. You run the file in AWS, and I click **Test setup** when you tell me you've finished.

Here is what I need from you:

1. Save the file in an empty folder, and run this from that folder:

   ```bash
   aws sts get-caller-identity
   ```

   Continue only if the output shows the AWS account meant for the bucket.
2. In that same terminal, run the deploy command as it's written. Our values are already filled in.

The stack is called `anthropic-storage-<RoleDigest>`, where `RoleDigest` is a 20-character value that the command already contains. I know this breaks our naming convention. Please leave it alone anyway, because the template refuses any other stack name.

A good deploy prints `Successfully created/updated stack` together with the stack's name. Send me that line when you see it, and I'll start the test.

Thanks,
Amara